**Why a file was read as a particular resource**

A file called `environment_staging.md` can be recognized as an environment from its name alone, but the name is the last thing consulted. Placement directly inside `agents/`, `environments/`, `memory_stores/`, `deployments/`, or `vaults/` outranks it, and a top-level `type` field outranks both. This first-match order is how `ant apply`, the `ant` CLI command (1.30.0 or later) for managing Claude API resources as files, infers a file's kind during a directory walk. A name prefix never identifies a vault.